A startup CTO wonders whether the hours her engineers spend improving how they code with AI will do anything for the AI product they sell. Rule 5 of "The Claude Code guide for startups" (Michael Segner, August 20, 2026) argues that it will. The rule is "Prototype, dogfood, productionize," where dogfooding means using a product internally. It rests on what the guide calls a flywheel: building with AI helps startups create disruptive products with AI. The guide's explanation is that developers who advance their agentic coding practices gain a stronger grasp of the model's capabilities and insight into how harness design evolves at the frontier. They can then apply that inspiration to their own agents and products. The guide says many of the featured startups have this flywheel at the heart of their development process.